**Comparing the stress tests in the merger-model skill**

The merger-model skill in Anthropic's anthropics/financial-services repository (investment-banking plugin) tests a deal's earnings-per-share (EPS) result in three ways: two sensitivity tables in Step 5 and a breakeven calculation in Step 6. Accretion means pro forma EPS rises above standalone EPS, and dilution means it falls below.

| Test | What varies | What it reports |
|---|---|---|
| Synergies vs. offer premium | Synergies of $0M, $25M, $50M, $75M, $100M; premiums of 15%, 20%, 25%, 30% | Accretion/dilution for each pairing |
| Cash/stock mix | 100% cash, 75/25, 50/50, 25/75, 100% stock | Accretion/dilution for Year 1 and Year 2 |
| Breakeven synergies | Synergies | The minimum needed for the deal to be EPS-neutral in Year 1 |

The first table moves two variables at once, crossing five synergy levels with four premium levels. The second changes how the deal is paid for and reports two years side by side. Breakeven differs from both in producing a single figure rather than a grid.

Two of the skill's notes bear on these tests. Wherever stock forms part of the payment, Claude is to use the acquirer's current share price for the exchange ratio and to note dilution from the newly issued shares. On synergies, the skill treats phase-in as critical, stating that Year 1 is often just 25-50% of the run-rate (full annual) amount, and Year 1 is the year in which breakeven is measured.